For a chat that belongs to a project, the `tags` object in the Claude Compliance API is `{}`. The field never holds the project's tags, and it shows the chat's own tags again once the chat moves out of the project. A Claude Enterprise export that follows tags through the Activity Feed should note that neither move, into or out of a project, records a `claude_chat_tags_updated` activity.